The quote from a governance consulting firm came in far above what a regional food bank could spend. Its operations manager, Tunde, still has to bring the board a full set of rules for how staff use AI tools.

Claude can do much of this work with him. It is able to research regulatory requirements and nonprofit-specific considerations, while Tunde supplies what only an insider has: knowledge of the food bank's mission and values. Together these let a nonprofit create a comprehensive AI governance policy without expensive consultants. Tunde describes the organization, uploads its existing policies, lists the sections he wants, and asks Claude to draft the document.

One outside expert remains necessary. Because legal compliance varies significantly by location, legal counsel should review the policy against the requirements of the food bank's jurisdiction before the board adopts it.